**When a folder already exists before the command that creates it**

On Linux and WSL, a sandboxed Bash command in Claude Code that tries to create a folder may fail, skip the step, or end up landing inside that folder. One explanation is a change from version 2.1.326, dated November 16, 2026: ahead of every sandboxed command, the sandbox started creating some missing folders itself, specifically ones given with `--add-dir`.